`~/.claude/plugins/config/claude-for-legal/litigation-legal/` is the directory where Anthropic's litigation-legal plugin stores all matter data. It holds `CLAUDE.md`, the practice-level practice profile, and a `matters/` folder:

```
~/.claude/plugins/config/claude-for-legal/litigation-legal/
├── CLAUDE.md
└── matters/
    ├── <slug>/
    └── _archived/
        └── <slug>/
```

Each matter has its own `<slug>/` folder, named by the matter's slug. Closed matters sit under `_archived/`, where they are readable but not active.